**What are the opening sections of a protocol generated by the clinical-trial-protocol skill? I want to know what the first half covers before I try it.**

A protocol from the clinical-trial-protocol skill, found in the healthcare plugin of Anthropic's anthropics/healthcare repository, has 12 sections. The first six headers, as the skill checks for them in the finished file, are:

```
# 1. STATEMENT OF COMPLIANCE
# 2. PROTOCOL SUMMARY
# 3. INTRODUCTION AND STUDY RATIONALE
# 4. STUDY OBJECTIVES AND ENDPOINTS
# 5. STUDY DESIGN
# 6. STUDY POPULATION
```

These six are all written in Step 2 and stored in `waypoints/02_protocol_foundation.md`. Step 5 later places them at the start of the combined document, `waypoints/protocol_complete.md`, ahead of Sections 7-12, and confirms that each header appears.